**Check what your error handler writes out**

An error handler that logs every message verbatim can record the content of Claude's reply without anyone intending it. With structured outputs in Java, a failure to map the JSON response onto your class produces a message that includes the response itself, put there as a diagnostic aid. Where that JSON could be sensitive, redact those parts or avoid logging it directly. The Claude Java SDK messages that need this care are its conversion errors.